Incoming requests around Zoom AI Companion's meeting Q&A have dedicated callbacks in the Zoom Meeting SDK for Windows. A request to enable reaches `onReceiveRequestToEnableQuery` with an `IMeetingApproveEnableQueryHandler*`, a request to start reaches `onReceiveRequestToStartQuery` with an `IMeetingApproveStartQueryHandler*`, and a request to send reaches `onReceiveRequestToSendQuery` with an `IMeetingApproveSendQueryHandler*`. The partner-built Zoom plugin's example groups these with `onQueryEnableActionCallback`, which takes an `IMeetingEnableQueryActionHandler*`. All four are overrides of `IMeetingAICompanionQueryHelperEvent`.

```cpp
void onReceiveRequestToSendQuery(
    IMeetingApproveSendQueryHandler* pHandler) override {}
```